A supplier's contract lands in the inbox of a commercial counsel at a food distributor, and the deal team wants to know which clauses to push back on. The contract review workflow of Anthropic's Legal Productivity Plugin begins with this command, after which he uploads the document:

```
/review-contract
```

He then provides context: which side he is on, the deadline and the focus areas. The README's sample wording is "We are the customer, need to close by end of quarter, focus on data protection and liability". What comes back is a clause-by-clause analysis against the team's playbook of standard positions, with GREEN/YELLOW/RED flags. For the YELLOW and RED items he also gets specific redline language, meaning proposed changes to the text. He can share the analysis with the deal team, and a licensed attorney should review it before it is relied on for legal decisions.